A page with a null `last_id` should not wipe out your place in the Claude Compliance API Activity Feed, and the saved place should change only after every page is written. This pseudocode handles both while walking toward older activities:

```text
cursor = stored_cursor
loop:
  if cursor is not null:
    page = GET /v1/compliance/activities?after_id={cursor}&limit=100
  else:
    page = GET /v1/compliance/activities?limit=100
  store(page.data)
  if page.last_id is not null:
    cursor = page.last_id
  if not page.has_more: break
persist(cursor)
```

Data is stored ahead of the cursor update, iteration ends when `has_more` is false, and the cursor is saved once afterward. This pattern is the backfill loop.